**Q: For browser or computer control with Claude, I assume I have to list every action as its own named tool in `tools`. True?**

Not with the toolsets in the Claude beta Messages API. The browser toolset (`BetaBrowserToolset20260801`) and the computer toolset (`BetaComputerToolset20260801`) are each a single `tools[]` entry that declares a whole tool family: the browser family or the computer family. These entries carry no `name`, unlike a custom tool, where `name` is required.

To narrow what is available, use the entry's `configs` to disable individual members. The model is then served the family's tool with those disabled members removed from its schema.